**`installation_preference` and `installation_preference_group_ids`**

These two optional fields belong to `org_library_submission_resolved`, the Compliance API activity (`GET /v1/compliance/activities`) for decisions on skill and plugin submissions to the organization library. `installation_preference` is the preference the submission was accepted with: "available", "auto_install" or "required". It is unset on a denial, and when an update to an existing library entry was accepted without one. `installation_preference_group_ids` is an array of the groups chosen to receive the accepted entry at that preference. It is empty on a denial and when no groups were chosen.